Imagine that Claude asks for two client tools and a web search in one Claude Messages API response, so the search waits while your code runs the two tools. Returning a `tool_result` for just one of them breaks the follow-up request. So does returning both while opening the user message with a line like "Results below." These two different mistakes share one 400 `invalid_request_error`, and its message includes `` `tool_use` ids were found without `tool_result` blocks immediately after ``. Count the results against the client calls, then check what precedes them.